**Q: One Claude Managed Agents agent, many sessions. Can most of them use one inference geography while a particular session uses another?**

Yes. In Claude Managed Agents, you put `inference_geo` in the agent's model configuration, and that pins the geography that serves model requests for sessions running the agent. When one session needs something different, override the value at session creation. The values are `"global"` (any available geography) and `"us"` (US-based infrastructure only), and the parameter is supported on Claude 4.6 and later models.

An agent with no pin behaves differently: it follows the workspace's default inference geo on each request. This setting covers model inference only. Where data is stored at rest is governed by the separate workspace geo, which Managed Agents also respects.